Marco, a student building an add-on that opens inside Zoom for a class project, gets nothing but an empty panel and has a minute before his partner joins.

The Zoom Apps SDK preflight runbook, in the partner-built Zoom plugin of the anthropics/knowledge-work-plugins repository, gives a 60-second blank panel triage with five confirmations:

1. The app URL is HTTPS and reachable directly in a browser.
2. The exact host is allowlisted in Marketplace, including subdomain differences.
3. There is no redirect loop, which shows up as repeated 30x responses in the network tab.
4. CSP and X-Frame-Options headers do not block use in Zoom's embedded browser.
5. The local tunnel URL in the app config matches the currently active tunnel.

Marco can start by pasting the URL into a normal browser, then compare hosts character by character, watch the network tab, review the response headers, and check his tunnel address against the config.